**Q: My Zoom Marketplace config has the callback URL with a slash at the end and my code sends it without one. That's the same address as far as OAuth cares, right?**

It is not treated as the same. According to the OAuth runbook in the partner-built Zoom plugin for Claude (anthropics/knowledge-work-plugins on GitHub), the `redirect_uri` sent in a Zoom OAuth token exchange must exactly match the Marketplace configuration. The runbook names four parts to match: scheme, host, path and trailing slash. A trailing slash in one place and none in the other therefore fails the check.

Compare the value your code sends with the Marketplace entry on all four parts. The runbook's decision tree lists error 4709 as a redirect mismatch, and its fix is correcting the exact redirect URI.